Product managers and designers at the healthcare company Doctolib can ship changes because a pull request no longer has to belong to the person who writes the code. They state clearly what they want, and an agent splits up the work, fits the requirements to the codebase, best practices and guardrails, then opens and maintains the pull request while absorbing feedback from human reviewers and review agents. Merging happens only after approval and is followed by checks on the outcome. Anthropic's case study credits this to Doctolib's remote agents, which run on Claude Code.